**After changing scopes on a Zoom app**

Adding a scope in the Zoom Marketplace is one of three actions recommended when a Team Chat API token lacks a permission. The user also has to re-authorize once scopes have changed, and the developer should confirm that Team Chat API calls carry the user token. These checks come from the OAuth troubleshooting guide in the Zoom plugin for Claude, a partner-built plugin in Anthropic's knowledge-work-plugins repository, where they address the error message "Invalid access token, does not contain scopes".